**Q: Thinking plus tools, no interleaved thinking. What makes Claude start reasoning again after a tool call?**

A new `user` turn outside the tool use cycle does. In the Claude API, that cycle runs from Claude's tool request, through the tool result you post, to Claude's reply. Without interleaved thinking (the feature that allows thinking between tool calls), the reply after the tool result is text only. Posting the tool result belongs to the cycle, so it doesn't prompt fresh reasoning. When the person sends their next message and you add it as a `user` turn, Claude generates a new thinking block and continues the conversation from there.